**Letting Claude upload files from a Python browser driver**

Allowing uploads in the Anthropic Python SDK's browser toolset (beta) takes a driver that implements `file_upload`, called `MyBrowser` here, and three constructor settings. Turn the member on in `configs`. Provide `confirm`, a callable returning `True` or `False` for each call, because `file_upload` can't be enabled without it; your own `make_confirm()` builds it. Then name the upload and download directories in `file_policy`, whose value is a `BetaLocalFilePolicy`. The example also keeps your `url_policy` function in place.

```python
from anthropic.tools.browser import BetaLocalFilePolicy

policy = BetaLocalFilePolicy(
    upload_roots=["/task/uploads"],
    download_dir="/task/downloads",
    expose_download_paths=False,
)

browser = MyBrowser(
    backend,
    configs={"file_upload": {"enabled": True}},
    confirm=make_confirm(),  # required for file_upload
    url_policy=url_policy,
    file_policy=policy,
)
```